Planning a weekend of maintenance, the solo developer of a wedding-speech drafting app lists every task involved in moving the Python `anthropic` package to 2.0.0. One line reads "license changed, find out what to rewrite", with two hours set aside for it.

Those hours aren't needed for code. The Claude API SDKs and the `ant` CLI go from the MIT License to the Apache License, Version 2.0 in the releases that first use API version `2026-10-21`, and the relicensing itself calls for no edits to application code. The move to the new API version has its own list of code changes, but none of them come from the license.

The one follow-up applies only to projects that record the licenses of their dependencies. If the speech app keeps such a list, its entry for `anthropic` should say Apache 2.0 once 2.0.0 is installed. Earlier versions of the package stay under MIT.